**Q: We have a dozen Azure workloads calling Claude. One Entra app registration apiece, or can we skip registrations altogether?**

Neither. Workload Identity Federation (WIF) to the Claude API needs one shared app registration, and every workload in the tenant can request tokens for it.

You can't skip it, because Microsoft Entra ID issues a token only when the requested audience exists in your tenant as an app registration with a service principal. This registration is what represents the Claude API audience. If it is missing, token requests fail with a "resource not found in tenant" error. The code depends on where you asked: the managed identity endpoints return `AADSTS50001`, and the Entra token endpoint returns `AADSTS500011`.